**AI Companion features in the Zoom Meeting SDK are settings-dependent**

AI Companion features in the Zoom Meeting SDK are settings-dependent, according to the meeting-sdk reference in the Zoom plugin for Claude (`anthropics/knowledge-work-plugins`). Which features are available depends on the account settings and the meeting settings. The features the reference lists are Query (asking AI Companion questions during a meeting), Smart Summary (an auto-generated meeting summary) and Smart Recording (highlighting key moments in a recording). On native platforms, the SDK's AI Companion controllers let an app check which ones are available.